**Design note: HTTP verbs and return types in beta organization methods of the Anthropic Python SDK**

A team wrapping `client.beta.organization` should account for three patterns in the methods below.

**Updates travel as POST.** An RBAC (role-based access control) group at /v1/organizations/rbac_groups/{rbac_group_id} is changed by `rbac_groups.update(rbac_group_id, **params)`, a POST returning `BetaRBACGroup`. The GET on that path, `rbac_groups.retrieve(rbac_group_id)`, returns the same type. A plugin's installation setting is changed by `plugins.installation_settings.update(target, *, plugin_id, **params)`, a POST to /v1/organizations/plugins/{plugin_id}/installation_settings/{target} returning `BetaPluginInstallationSetting`.

**Deletions have dedicated result types, and the method name varies.**

| Method | DELETE path | Returns |
|---|---|---|
| `rbac_groups.delete(rbac_group_id)` | /v1/organizations/rbac_groups/{rbac_group_id} | `BetaDeletedRBACGroup` |
| `rbac_groups.members.remove(user_id, *, rbac_group_id)` | /v1/organizations/rbac_groups/{rbac_group_id}/members/{user_id} | `BetaDeletedRBACGroupMember` |
| `plugins.installation_settings.remove(target, *, plugin_id)` | /v1/organizations/plugins/{plugin_id}/installation_settings/{target} | `BetaDeletedPluginInstallationSetting` |

The `*` makes the parent ID keyword-only. A wrapper cannot reuse the order of `members.list` and `members.add`, which take `rbac_group_id` first, or of `installation_settings.list(plugin_id, **params)`. That last method is a GET on /v1/organizations/plugins/{plugin_id}/installation_settings returning `SyncPageCursor[BetaPluginInstallationSetting]`.

**POST also carries validation.** A plugin marketplace is validated through `plugin_marketplaces.validate_archive(**params)` at /v1/organizations/plugin_marketplaces/validate_archive or `plugin_marketplaces.validate_repository(**params)` at /v1/organizations/plugin_marketplaces/validate_repository. Because both are POST requests that return a `BetaPluginMarketplaceValidationReport`, one wrapper return type covers the two.